**Q: How often does Claude Duet actually look at my accounts, and can I control how much it pings me?**

Claude Duet, Anthropic's proactive agent app, checks your connected accounts every few hours. It does not watch them continuously, and Anthropic gives a practical reason: nonstop checking would consume your plan's usage limits much faster. You do have a say in the messages, since you can tell Claude Duet which things you want to hear about and how often. The app is designed around Claude Opus 5.5, and in the article introducing it Anthropic said it was still testing Claude Duet's judgment about when to message people and would keep tuning that judgment based on what testers report.